**`CacheControl` on a system `TextBlockParam`**

`CacheControl` is a property of `TextBlockParam` in the Claude API C# SDK. When the block holds a long system prompt, assigning a `CacheControlEphemeral` to this property marks that prompt for prompt caching. Because the marker belongs to a block, the `System` property is written in its list form here, as a concrete `List<TextBlockParam>`; array literals are not converted. In the example, `longSystemPrompt` is a `string` variable with the full instructions.

```csharp
System = new List<TextBlockParam> {
    new() {
        Text = longSystemPrompt,
        CacheControl = new CacheControlEphemeral(),
    },
},
```